**`AGENTS.md`, `CLAUDE.md` and stored memory as untrusted text**

`AGENTS.md` and `CLAUDE.md` files that other people can edit, along with stored memory, call for one test before their text is sent through the Claude API: would the user expect Claude to trust it? If not, the text goes only in a `tool_result` block, the block that returns a tool's output, starting with the very first version. The reason is indirect prompt injection. The text must stay out of system messages and out of the text of user messages. In new conversations it must also stay out of `system`.